An office manager named Helen asks her developer why the assistant that fills in supplier order forms "keeps looking at the screen" after each click. Surely, she says, a click on "Next" just goes to the next step.

The assistant is Claude working through computer use, and from Claude's perspective a click has no guaranteed outcome. Pressing a button could navigate to a new page, open a menu, or trigger any number of other changes. If Claude could not see the result, it would have no way of telling whether the action succeeded or what state the environment is now in. The screenshot that Claude receives right after each action answers both questions. In Helen's order form, it shows Claude whether "Next" loaded the following page or opened something else, and Claude picks its next step from what it sees.